Claude Code's binaries for every platform changed in version 2.1.339 to be compiled ahead of time. They ignore `BUN_INSPECT` and most `BUN_OPTIONS` flags, and on Linux and macOS they need a stack limit of at least 540 KB. On Linux, Claude Code may fail to start under three conditions: with `vm.overcommit_memory=2`, at some `ulimit -d` values under 7 GB, or as x64 under Rosetta with its cache on.